**Our team already has a workspace-scoped Developer API key. Is that enough for Terraform to create workspaces and add members?**

No. On the Claude API, the Anthropic Terraform provider can't use a workspace-scoped Developer API key for workspaces, workspace members, external keys, OpenTelemetry destinations or the organization user data sources. For that group, use a federation profile whose rule has `org:admin`, a login made with `--scope org:admin`, or an Admin API key.

The Admin API key comes with a caveat that affects your plan. To change workspace members (`anthropic_workspace_member`), external keys (`anthropic_external_key`) or OpenTelemetry destinations (`anthropic_telemetry_destination`), use an `org:admin` token, meaning the federation or login route. Since you want to add members, choose one of those two.